Priya, who directs a two-person animal rescue, downloaded a fundraising calendar last autumn and abandoned it in the second week. It called for more work than she could fit between vet runs and adoption visits. This year she wants a schedule sized to the time she really has.

Claude Cowork fits that need, as the Claude Academy tutorial "Plan a year-end campaign with Claude" shows. In its example, an operations lead at an organization without marketing staff has five hours a week for a year-end campaign, and Claude builds her a campaign plan that fits those hours. Priya can follow the same approach: tell Claude in Claude Cowork how many hours a week she can give the campaign, and ask for a plan built around that limit instead of trimming a generic calendar herself.